**I'm convinced my SPIRE agent is broken: it says `no identity issued` during my Claude API setup. Should I reinstall it?**

Check where you ran the command first. The SPIFFE Workload API attests the process that calls it, so `spire-agent api fetch jwt` run from an unattested host shell returns `no identity issued`. This is the most common failure when verifying SPIFFE federation with the Claude API.

Rerun the fetch as the workload. For a Kubernetes registration entry, that means a pod that satisfies the entry's selectors and has the agent socket mounted. On a VM or bare-metal host, it means the user or process matching the entry's `unix:` selectors.